`report.html`, the eval report produced by the claude-api skill, renders as a pure eval viewer when the only variant on disk is a single baseline. In that state it shows a per-case table along with click-through transcripts. A report made with the lite builder, `build-report-lite.mjs`, offers links to trace files in place of those click-through transcripts.